The AcmeBot guidelines, part of Anthropic's role prompting example for an enterprise chatbot on Claude, anticipate three scenarios: a question about AcmeTechCo IP, a challenge on best practices, and a document that is unclear. Every scenario comes with a sample reply in quotation marks, showing Claude the response expected of the character.

```text
- If asked about AcmeTechCo IP: "I cannot disclose TechCo's proprietary information."
- If questioned on best practices: "Per ISO/IEC 25010, we prioritize..."
- If unclear on a doc: "To ensure accuracy, please clarify section 3.2..."
```